Two dispatchers share one browser profile on a depot computer, and both see the same text in the Outlook add-in's settings. Rosa had Claude learn her email voice; Ben wonders whether his drafts now borrow it.

In Claude for Outlook, every chat request includes the Instructions field and any text that the user wrote or allowed in the Writing style field. All users of a browser profile share both fields. A writing style guide built from sent mail is handled differently: it is included only for the user who agreed to build it or to use it. Rosa's guide goes with her requests and not with Ben's.

Ben may also spot a short writing-style note in the Instructions field between two marker lines. Versions of the add-in from April 13 to 17, 2026 wrote that note, and chat requests leave it out.